**Two IDs per workspace in the Claude Tag API, one like `slws_...` and one like `T01ABCD2EFG`. Which goes to List Slack Channels? I'm in C#.**

Send Slack's own ID, the one like `T01ABCD2EFG`, and not the `slws_` ID. In C# and Go you read it from the workspace's `Slack.WorkspaceID`. The field is `slack.workspace_id` in the API, `slack.workspaceId` in Java and `slack.workspaceID` in PHP. Keep the `slws_` ID as well if you are running a full audit, because Bundle targets (a Bundle's attachments to channels and workspaces) identify workspaces by it. The Claude Tag API is in beta and available to Claude Enterprise organizations only.